On-demand compaction in the Claude API (beta `compact-2026-09-04`) offers a way to change `system` or `tools` without losing any thinking. Such a change can invalidate the thinking in kept turns, the turns left unsummarized after the `compaction` block. The sequence that avoids this has two steps. Compact the whole conversation first, keeping no turns. Then send the new `system` or `tools` on the next request.